A `clear_thinking_20251015` edit with no `keep` value falls back to `{type: "thinking_turns", value: 1}`, whichever Claude model handles the request. That applies even to models such as Claude Opus 4.5 and later, whose per-model default retains all prior thinking. The per-model default takes effect only when the request leaves the strategy out altogether. This strategy is thinking block clearing, part of the Claude API's beta context editing (header `context-management-2025-06-27`). The bare form looks like this:

```python
{"type": "clear_thinking_20251015"}
```